**When my retry loop for changing a Claude Enterprise plugin's served version runs out of attempts on server errors, what should it report?**

Report what the plugin actually serves, not an assumed failure. After any `5xx` from the Plugins API's `POST /v1/organizations/plugins/{plugin_id}`, the served version might have changed despite the error. Repeating the request is safe, so retry with backoff up to a limit of your own choosing. Before you stop, get the plugin and read `served_version_id`. In the Python SDK:

```python
client = anthropic.Anthropic()

plugin = client.organization.plugins.retrieve("plugin_01Hq3vX8kZcN2mB7pR4tY9wL")
print(f"served_version_id: {plugin.served_version_id}")
```

If the printed ID matches the one you sent, members are being served that version. The lookup needs the `read:plugins` scope, while the change needs `write:plugins`.